An internal auditor is reading about banks that let software extract figures from documents, and he has a practical question: what happens when the software is unsure of its answer, and who decided the rules for that?

Anthropic's MVB Bank case study answers both for MVB Bank, which builds "digital workers," reusable automations for routine manual work, most of them on Claude. The bank's AI team worked with Information Security to put governance in place before the first build. Two rules came out of it. A person is always in the loop when AI is involved. And each digital worker has a confidence threshold, a level its result must reach, which is set through testing. Any result that falls short of the threshold goes to a person for review. An uncertain answer therefore reaches a human reviewer under rules that existed before the first digital worker did.